**Briefing: The Sumble Plugin in the Claude Marketplace**

**What it is.** Sumble appears among the plugins in the Claude marketplace on claude.com, and its listing carries an "Add to Claude" link. The plugin lets people research any company from within Claude, under the tagline "Deep research any account's teams, tech, and people."

**What it claims.** The listing says that with Sumble, hours of manual account research become a single query. This is the listing's own description of the benefit.

**How many tools.** A total of 23 tools is listed for the plugin.

**List handling.** Eight of the 23 concern lists, divided evenly between two kinds. For lists of organizations, Sumble provides `CreateOrganizationList`, `AddOrganizationsToList`, `ListOrganizationLists` and `GetOrganizationList`. For lists of contacts, it provides `CreateContactList`, `AddContactsToList`, `ListContactLists` and `GetContactList`. In each set, the list tool and the add tool contain a plural noun (as in `ListContactLists` and `AddContactsToList`), while the get tool and the create tool are singular throughout (as in `GetContactList` and `CreateContactList`).

**The first and last entries.** The tool list opens with `GetAccountInformation`, `GetMyCompanyProfile` and `LogOut`, in that order, and it closes with `Query` and `ListTables`. Despite its verb, `ListTables` has tables as the object in its name, which sets it apart from the two tools named for listing organization lists and contact lists.